While reading outbound request logs, Mei, a network administrator at a university lab, sees three kinds of calls leaving the machines that host the lab's sandboxes and wants to label each one. They match three of the Work endpoints in the Claude API's beta Environments reference:

```
GET  /v1/environments/{environment_id}/work/poll
POST /v1/environments/{environment_id}/work/{work_id}/ack
POST /v1/environments/{environment_id}/work/{work_id}/heartbeat
```

The first is Poll for Work, the only `GET` of the three and the only one without a `work_id`. The second is Acknowledge Work, and the third is Record Heartbeat. All three are called automatically by the pre-built environment worker in the SDKs and CLI, which orchestrates sessions with self-hosted sandbox environments, so nobody in Mei's lab needs to invoke them directly.